**Q: How do I limit the damage from prompt injection in the claude-quickstarts Slack Managed Agents bridge?**

The bridge passes whatever a Slack user typed to an agent that has `bash` and web fetch, no human approval, and unrestricted egress, so an injected instruction may be followed. The quickstart's setup guide gives three pieces of advice for containing that:

1. Keep secrets out of the sandbox.
2. Scope any repo or MCP credentials you add to what a hostile message should be able to touch.
3. Consider switching `environments/slack-assistant.yaml` to `limited` networking with an allowlist, in place of unrestricted egress.

These matter because wrapping messages in `<slack_message>` tags only lowers the odds that an injection works.